**`client.Messages.New`: the basic call in the Anthropic SDK for Go**

`client.Messages.New` sends a message to the Claude API from Go. Here `client` is the value returned by `anthropic.NewClient`. The basic pattern passes `context.TODO()` and an `anthropic.MessageNewParams` value holding `MaxTokens` set to 1024, one user message, and a model constant. The results land in `message` and `err`.

```go
message, err := client.Messages.New(context.TODO(), anthropic.MessageNewParams{
	MaxTokens: 1024,
	Messages: []anthropic.MessageParam{
		anthropic.NewUserMessage(anthropic.NewTextBlock("What is a quaternion?")),
	},
	Model: anthropic.ModelClaudeOpus5_6,
})
```